Staring at an empty "Headers" tab in her API testing app, the developer of a gym class-booking service wonders what to fill in. She has typed her key and the URL for creating a Claude agent, and she suspects that more is expected.

Raw HTTP requests to the Claude Managed Agents API carry four headers:

```
Content-Type: application/json
x-api-key: $ANTHROPIC_API_KEY
anthropic-version: 2026-10-21
anthropic-beta: managed-agents-2026-04-01
```

The first declares the JSON body. The second holds her API key, written here as the shell variable `ANTHROPIC_API_KEY`; in the testing app she supplies the key's value. The third sets the API version to `2026-10-21`. The fourth is the beta header, `managed-agents-2026-04-01`, since Managed Agents is a beta. The same four headers go on her requests to `/v1/environments`, `/v1/agents` and `/v1/sessions` at `https://api.anthropic.com`.